An administrator who wants to know which colleagues took a Claude Academy course, and which of them finished it, can retrieve that information programmatically. The organization must be on Claude Enterprise and must not have HIPAA readiness enabled. The data comes from the Admin API's Claude Academy enrollments endpoint, authorized by an Enterprise Admin API key carrying the scope `read:academy`.